**Every ticket is filed under the same name**

A help-desk vendor maps each API key to one person. After a customer on a Claude Enterprise plan adds the vendor's remote MCP server as a custom connector, every ticket that any employee creates through Claude appears under a single name.

The connector uses a static credential, an API key or bearer token that Claude sends in a request header on every call. On Team and Enterprise plans, an Owner enters that credential for the whole organization, so every member's requests carry the same key. The server therefore shouldn't use the key to identify the user.

Because these tools need to act as the individual employee, the vendor should use OAuth 2.0 instead. With OAuth, each user signs in to the help-desk service with their own account when they connect.